The Claude Cookbook customer service agent recipe (published April 3, 2024; Python `anthropic` SDK; model set to `claude-opus-5-5`) runs entirely on simulated data. Its `get_customer_info` function knows only customers C1 and C2, while `get_order_details` and `cancel_order` recognize only orders O1 and O2. The recipe proposes two ways to expand the example. The first is to integrate the tools with an actual customer database and order management system. The second is to add more tools so that the chatbot handles a wider range of customer service tasks.